**True or false: checking your grasp of tool context features on Claude Platform**

**1. Setting `defer_loading: true` on tool definitions is the entire setup for tool search.**
False. Tool search is the feature that loads tool definitions on demand, and its setup has two parts: mark the definitions with `defer_loading: true`, and add a tool search tool.

**2. A deferred tool definition is in the context window from the first turn.**
False. It stays out of the window until Claude asks for it, at which point Claude discovers it on demand.

**3. In programmatic tool calling, the developer writes the script that chains the tools.**
False. Claude writes the code block, and Anthropic's code execution sandbox runs it. The feature folds a sequence of tool calls into that one block, which reduces `tool_result` roundtrips.

**4. If a programmatic tool calling script calls five functions, five intermediate results are added to the conversation history.**
False. One script takes the place of five `tool_use` and `tool_result` roundtrips and calls all five functions from within the sandbox. The intermediate results never reach the history.

**5. Programmatic tool calling fits a chain of calls that can run as a single script.**
True. That is the situation it is meant for.

**6. For a tool list that is large but fixed, prompt caching is the right choice.**
True. Prompt caching lets later requests reuse a cached prefix. Stable tool definitions are cached one time, and that prefix is reused across thousands of requests.